**How rated conversations are kept apart from identity and other chats**

A conversation rated in one of Anthropic's commercial products is not merged with the other conversations that the same person has had with Claude. By the time Anthropic puts the feedback to use, for example for research or model training as permitted under applicable laws, it is also no longer tied to user and customer IDs. Anthropic describes that second safeguard as de-linking, and both practices apply to feedback submitted through the thumbs up/down button.